A slide deck for a pet-supply retailer's shopping assistant lists what comes with its Claude deployment, and the developer presenting it copied one bullet from an older deck without checking whether it applies. The assistant's requests go to Claude Models on Google Cloud (Google managed), and the copied bullet says Access Transparency.

That bullet should be deleted. Access Transparency doesn't cover requests to Claude Models on Google Cloud (Google managed), so it does not apply to this assistant's traffic. It should not be confused with Enterprise Frontier Safeguards (EFS), which is offered in beta on Google Cloud's Agent Platform. With EFS, Cloud Storage buckets in the retailer's Google Cloud project hold encrypted copies of the prompts and responses that EFS covers, and access comes through the Anthropic account team or, without one, the Anthropic sales team.